**Q: Keys for Claude Code's model picker? I need to change effort and try a model for just one session.**

In the model picker, Left lowers the effort level and Right raises it. Pressing `s` applies the highlighted model to this session only. These defaults belong to the `ModelPicker` keybinding context, and the matching action names are `modelPicker:decreaseEffort`, `modelPicker:increaseEffort` and `modelPicker:thisSessionOnly`.

Each action can be given another key. Run `/keybindings` to open `~/.claude/keybindings.json` and add a `ModelPicker` block. This example makes `o` apply the highlighted model for the current session only:

```json
{
  "bindings": [
    {
      "context": "ModelPicker",
      "bindings": {
        "o": "modelPicker:thisSessionOnly"
      }
    }
  ]
}
```

Claude Code picks up the change without a restart.